# Plugin dependencies in Claude Code

A Claude Code plugin can rely on another plugin, for example by calling that plugin's MCP server or one of its skills. The plugin it relies on is a *plugin dependency*. For each dependency, the author can declare a *version constraint*: a semantic-version range, such as `^2.0` or `~2.1.0`, that the author has tested against.

Dependencies go in the `dependencies` array of the plugin's `.claude-plugin/plugin.json` manifest. One array can hold unversioned and constrained entries side by side:

```json
{
  "name": "deploy-kit",
  "version": "3.1.0",
  "dependencies": [
    "audit-logger",
    { "name": "secrets-vault", "version": "~2.1.0" }
  ]
}
```

The two entries behave differently when the dependencies publish new releases. `audit-logger` has no constraint, so `deploy-kit` accepts every new release of it. If one of those releases renames an MCP tool that `deploy-kit` calls, `deploy-kit` breaks for everyone who updates.

`secrets-vault` carries the range `~2.1.0`. When it comes from a git-backed source, users with `deploy-kit` installed keep receiving its `2.1.x` patches and never move to `2.2`. The author decides when the larger upgrade happens by testing `deploy-kit` against the newer `secrets-vault` release and then publishing a new version of `deploy-kit` with a wider constraint.